"How agentic is their work?" is a chart, currently in beta, on the Overview page of the Claude Enterprise Analytics dashboard. It shows how agentic the work is across the organization, where agentic work means that Claude runs code or works with files and returns finished work for the member to review. The chart also gives a wider view across products, which is useful alongside per-member activity data from the Analytics API.